The onboarding skill of the Bondery plugin for Claude introduces Bondery, a personal relationship manager (PRM), along with the skills a person can use. It is meant to run on two kinds of occasion: after the plugin has been installed, and when the user asks what Bondery is or what it can do.